**Q: Our OpenTelemetry dashboard counts Claude Code skill usage. Can we split skills that people typed from ones Claude picked itself?**

Yes. Group the `claude_code.skill_activated` event by its `invocation_trigger` attribute, which Claude Code 2.1.126 (May 1, 2026) introduced. The attribute records how the skill was invoked and carries one of three values:

- `"user-slash"`
- `"claude-proactive"`
- `"nested-skill"`

The same release made `claude_code.skill_activated` fire for slash commands that a user types. Keep that in mind when you compare periods: events from 2.1.126 onward include user-typed slash commands, and the `invocation_trigger` attribute was new in that version, so events from older installations lack it.